**Starting a directory submission for a Claude plugin or connector**

To get a plugin bundle or an MCP connector into Anthropic's directory, a developer selects **Submit new** and then answers the question **What would you like to submit?** with either **Plugin bundle** or **MCP connector**. Each kind has its own pre-submission checklist and submit page, which come next. All of this starts in the developer portal, found at claude.ai/directory/manage, and existing listings are maintained there as well.